**If my `!fork` attempt fails, will there be an error or a half-finished post sitting in the other team's channel?**

No. When Claude Tag (Claude in Slack) can't set up a fork you requested with `!fork`, nothing is posted in either channel. Claude replies with a note that only you can see.

Before retrying, check the command's requirements. The thread you fork from must be in a public channel and include Claude, and the prompt is required. For `@Claude !fork #channel <prompt>`, the destination must be public, picked from Slack's `#` autocomplete, and have both you and Claude as members. On Enterprise Grid, a channel shared across workspaces can't be the destination, and another workspace must be paired to the same Claude organization.